**Q: I'm new to this. I want Claude to analyze a sales dataset by running code and then hand me back a chart. How do I get the data in and the chart out?**

Pair the code execution tool with the Claude Files API, which is particularly useful for this workflow. The Files API covers both directions.

On the way in, you upload inputs such as datasets and documents, and each upload gives you a unique `file_id`. In a Messages request, a `container_upload` content block sends that file to the code execution tool.

On the way out, files that the code execution tool creates, such as your chart, can be downloaded through the Files API. Because the dataset stays stored under its `file_id`, follow-up analyses can reference it without another upload.